**A policy generator that scopes everything to a workspace**

An agency building chat widgets for florists generates IAM policies with a script. The script pairs every Claude Platform on AWS action with a workspace ARN. The widgets authenticate with API keys, and a setup tool lists the available workspaces.

Two of the actions involved do not bind to a workspace, so the script needs exceptions. `ListWorkspaces` is account-scoped, and naming a workspace ARN on it has no effect. `CallWithBearerToken` is an authentication-layer action with no route of its own, and any principal that authenticates with an API key needs it. Both take `"Resource": "*"` and fit in one statement:

```json
{
  "Effect": "Allow",
  "Action": [
    "aws-external-anthropic:ListWorkspaces",
    "aws-external-anthropic:CallWithBearerToken",
    "sts:TagGetWebIdentityToken"
  ],
  "Resource": "*"
}
```

`sts:GetWebIdentityToken` must be allowed too, since every caller needs both STS actions.